On a Claude Team or Enterprise plan with the new Organization settings menu, one entry may sit higher in the menu than the grouped sections such as Organization and Spend. That entry is Home. Whether it shows up depends on the organization: those that have a Home page find it positioned over the sections, not inside one of them.